Platform support for the SDK tool runner, the helper that runs tools automatically when Claude calls them, carries beta status in each of these places:

| Platform | Status |
|---|---|
| Claude API | beta |
| Amazon Bedrock | beta |
| Amazon Bedrock (bedrock-runtime) | beta |
| Claude Platform on AWS | beta |
| Claude Models on Google Cloud (Anthropic managed) | beta |
| Claude Models on Google Cloud (Google managed) | beta |
| Microsoft Foundry | beta |